**Q: Steps to shut down an MCP tunnel for good? Claude Console, admin role.**

The action is called **Archive**. For MCP tunnels on Claude Platform, which are in research preview and carry traffic to MCP servers in your private network, do the following:

1. Go to the MCP tunnels page at `platform.claude.com/workspaces/default/resources/mcp-tunnels`.
2. In the workspace picker in the sidebar, select the workspace that holds the tunnel.
3. Open the row menu for the tunnel.
4. Select **Archive**.

Confirm that you have the right row before the last step. The tunnel stops accepting connections at once, and archiving is permanent.